Zero data retention (ZDR) eligibility does not extend to Claude Managed Agents, which is in beta under the header `managed-agents-2026-04-01`. One exception exists: self-hosted Managed Agents under Legacy ZDR. Sessions in Managed Agents are stateful resources, and a session's transcript persists until you delete it. Sessions that run in cloud environments fall outside the self-hosted exception.